**Q: I suspect the hillclimb adapter is choking on some of my files, but `report.html` shows no diagnostics at all. Where do I see them?**

They appear on stderr, and only when `build-report.mjs` runs under `--check`. The adapter's `load()` returns three diagnostic fields in memory for that script to print:

```ts
warnings?:    string[],
errors?:      string[],
trace_stats?: object[],
```

`build-report.mjs` strips all three before it writes `state.json` or `report.html`, so neither file will ever contain them. The reason is their content: adapter diagnostics can include absolute paths and filesystem error text. Run the build with `--check` and read the terminal output to find out what the adapter reported.